**Another process is holding port `53280`**

Claude Desktop opens a loopback listener to receive the result of a managed MCP server's browser sign-in, using port `53280` unless the entry sets a different one with `oauth.callbackPort`. From version 20.24353.0, Claude Desktop can avoid a conflict on `53280` by registering its own client with another port. When sign-in does fail because some other process occupies the callback port, the remedy is to release the port and have the user repeat the sign-in. The failure is reported as a port-in-use error.